**"Too many attempts in a short time." in Claude Tag**

"Too many attempts in a short time." is a message in the **Connect an authorization server** dialog of Claude Tag's **Federated agent access** page. It reports a general request limit. It has no link to the connection check that runs for gateways, since registering an authorization server's token endpoint never runs that check. The admin should wait for the time the message names and then try again.